**Where message attachments go in a Claude Desktop session over SSH**

A file attached to a message in a Claude Desktop SSH remote session is stored on the remote host, and it stays there after the session ends because attachments aren't removed at that point. An administrator or user looking for these files will find them in the SSH user's home directory on the host, in a folder named for the session: `~/.claude/uploads/<session-id>/`.